**Does turning on adaptive thinking mean I can read it?**

*I figured `thinking: { type: "adaptive" }` is all it takes to stream Opus 4.7's reasoning to my users. A colleague says there's a second setting. Who's right?*

Your colleague. The `thinking` object on the Claude API also has a `display` field, and on Fable 5/5.1/5.2, Mythos 5/5.1/5.2, Opus 4.7+ and Sonnet 5+ its default is omitted, which leaves the streamed thinking text empty. Summaries of the thinking are opt-in, so ask for them inside the same object. In TypeScript:

```typescript
thinking: { type: "adaptive", display: "summarized" },
```

With that in place, read the text from `event.delta.thinking` on `content_block_delta` events whose `delta.type` is `thinking_delta`. Should you later move to Claude Opus 5.6 or Claude Sonnet 5.6, note that those two send a summary only when its thinking block finishes.